With `blockReadsOutsideWorkingDirectories` set in Claude Desktop on 3P, shell commands in Code sessions are handled according to whether Claude Code's sandbox runs. Where it does, most reads in user folders are refused. Where it does not, Claude Code asks when it spots such a read, unless the check in Auto mode (the mode where Claude decides which actions need approval) runs on Anthropic's API and makes the decision. Claude Code cannot see what a script or program reads.